Did the change go through? A property management firm's developer asks this after a `503` interrupts a script that sets Claude up in a Slack channel, adds a domain entry and removes an old resource.

A `503` from the Claude Tag API, in beta for Claude Enterprise organizations, doesn't say whether the change was stored. What he can learn depends on the request:

- For channel setup, the `503` has no error code, and the channel might already be set up.
- For adding a domain entry or credential, a resend that returns `domain_already_exists` or `credential_already_exists` is what follows when the first attempt was stored.
- For `DELETE`, a `404` on the resend means that the resource is already gone.

Credentials need one more check on `DELETE`. Replacing a secret in claude.ai changes a credential's ID, so he lists the Bundle's credentials and compares name and hosts.